An identity engineer at a university research lab, Ingrid, is setting up workload identity federation (WIF) with Anthropic. She needs to register an issuer, see which ones her organization already has, and inspect a particular one.

Anthropic's beta Organization API handles these with three federation issuer endpoints:

```
POST /v1/organizations/federation_issuers
GET  /v1/organizations/federation_issuers
GET  /v1/organizations/federation_issuers/{federation_issuer_id}
```

The `POST` is Create Federation Issuer. The `GET` on the same path is List Federation Issuers, and the `GET` with a `federation_issuer_id` is Get Federation Issuer, which returns one.

Every one of the three requires an OAuth access token with the `org:admin` scope, and Admin API keys are not accepted. Ingrid can obtain the token with `ant auth login --scope org:admin` or from a WIF rule.